**Q: After provider contracting, where was Curative taking agents next?**

To care navigation. According to the November 10, 2026 claude.com article on Curative, part of the "How startups build with Claude" series, the health insurer planned to bring agents to that area next. The stated aim was to extend the reach of the 130 people who guide and coach Curative's members. The article presented this as a plan. At that date Curative already ran Gwen, an agent on Claude that works provider deals from outreach to signature, and Brad, an Opus-based agent that helps sell the plan to employers.